Yuki, a data engineer, likes a plugin her team uses in Claude chat, but in the browser several of its pieces are inactive. She wants every component working, on her own workstation.

Claude Code is the fit. There, a plugin runs in full on the user's computer, including its skills, sub-agents, hooks, and MCP servers. Chat, by contrast, runs neither hooks, sub-agents, nor a plugin's local MCP server.

To get the plugin into her terminal, Yuki signs in to Claude Code v2.1.273 or later with the Claude account that has it installed, and it syncs when Claude Code starts. An API key sign-in or a cloud provider such as Amazon Bedrock won't sync it. Because a local MCP server runs with the same permissions as any other program on her machine, she should install plugins only from sources she trusts.